**Several old reminders are visible; which one counts?**

When reminders accumulate in a Claude API conversation as ordinary text, the most recent is the one that a model with preserved thinking, such as Opus 5.5 or Claude Haiku 5.5, acts on. There is no need to remove the older ones, and doing so would be an edit that invalidates the thinking after it. Sonnet 5.5 should not receive a reminder after every tool result in any form. This pattern serves when beta `mid-conversation-system-clear-at-2026-08-21` is unavailable: add a `text` block after the `tool_result` blocks within that user message.